**Q: I'm pretty new to building with AI, and honestly my biggest struggle is getting across what I actually want. Is there a name for that skill in the AI fluency material?**

That skill is called Description. It is one of four competencies in the 4D Framework for AI Fluency, taught in Claude Academy's AI Fluency for Builders course. Description means communicating clearly what you need and how you want AI to approach it, so it includes both the goal and the way of working toward it.

For builders, it covers questions about how to communicate requirements and intent clearly. Description pairs with Discernment, the evaluation of AI's output, to form the inner loop that guides daily AI interactions.